**I'm planning a progress bar for my Claude API Message Batch. The succeeded count should tick up as each request finishes, right?**

No, the counts don't move one request at a time. Every request in a Message Batch begins as `processing`, and it shifts to another status only when processing of the whole batch ends. The `request_counts` object has five keys, `processing`, `succeeded`, `errored`, `canceled` and `expired`, and looks like this:

```json
"request_counts": {
  "canceled": 10,
  "errored": 30,
  "expired": 10,
  "processing": 100,
  "succeeded": 50
}
```

The five values always add up to the total number of requests in the batch. To tell whether the batch is done, check `processing_status`, which is `in_progress`, `canceling` or `ended`.